**Targeting one tool or one command with a Claude Code hook**

A guardrail that runs before tool calls, on the PreToolUse event in Claude Code, can be aimed at two levels. Choosing the tool, such as `Bash`, is done with the `matcher` field. Restricting the hook further to a particular command, such as curl, takes a line like `"if": "Bash(curl *)"` on the hook itself, and this `if` field is optional. To confirm that Claude Code has picked up the hook, run `/hooks`.